Is there an application step before Claude Fable 5.2 can run at fast speed? For an organization in the Start, Build or Scale usage tier on Claude Platform, there is none, and the same goes for Claude Mythos 5.2 and Claude Opus 5.5. An organization still in the Evaluation tier has a different prerequisite, which is moving into one of those three tiers first. What the eligible tiers receive is the default fast mode rate limit, the allowance for fast mode requests, which produce more output tokens per second at premium pricing.